Streaming a Messages response, counting tokens, and calling the Models endpoints all work under either of two Workload Identity Federation scopes in the rule's workspace, so those calls do not settle the choice. The other Claude API calls do. A workload that touches Files, Skills, or Managed Agents and their sessions needs the scope for all non-administrative endpoints, `workspace:developer`. One that stays with inference endpoints, such as the OpenAI-compatible chat endpoint, fits `workspace:inference`.